**Troubleshooting: an agent loses a specific number after compaction (Claude API, Python)**

**Symptom.** An agent using the `compact_20260112` context edit still knows the main findings after compaction fires, but an exact value from a document it read earlier is missing.

**Cause.** Compaction replaces older conversation with a model-generated summary, and summaries are selective. Facts central to the task, such as key figures the agent noted, identities and major comparisons, usually make it in. Obscure specifics usually do not. In one research-agent run, a summary of about 2,783 tokens kept all three high-level facts that were checked and none of three appendix table values, one of them a heterogeneity statistic.

**Confirm which edit caused it.** Tool-result clearing (`clear_tool_uses_20250919`, used with the `context-management-2025-06-27` beta) loses information another way: the entire tool result is dropped and stays unavailable until it is fetched again. With compaction, the gist remains and the verbatim detail is what disappears.

**Fix.** Use `instructions` to spell out the kind of detail that went missing:

```python
context_management={
    "edits": [{
        "type": "compact_20260112",
        "trigger": {"type": "input_tokens", "value": 150_000},
        "instructions": (
            "Summarize this research agent transcript. Preserve every "
            "quantitative lifespan figure and effect size with its "
            "source organism, and note which documents have been read "
            "and which remain. Wrap the summary in <summary></summary>."
        ),
    }]
}
```

For a coding agent, the equivalent wording is "Focus on preserving code snippets, variable names, and technical decisions."

**Caution.** Custom `instructions` override the default summarization prompt completely, so they need to frame the whole summary. Compaction also remains a lossy step and does not offer verbatim fidelity on specifics.